The earnings-analysis skill in Anthropic's anthropics/financial-services repository requires every URL in its earnings update report to be a clickable hyperlink, with no raw URLs displayed as plain text. The links must be tested and working, so that Ctrl+Click opens the correct page. SEC filings link to the EDGAR viewer. The earnings release, transcript and presentation are each hyperlinked, and prior guidance links to the previous quarter's materials. These rules are part of the mandatory Citations checks.